**Q: What do I have to tell the AI to get it to draft a roster for a mixed team of people and an agent?**

The roster prompt in Claude Academy's course "Building Effective Human-Agent Teams" needs four things from you: the team members, what each is good at, the project, and its deadline. It begins like this:

```
Here's my team and a project we're starting: [team members and what each is good at; the project and its deadline]. Propose a roster for a human-agent team that includes one shared AI agent like you.
```

Replace the bracketed text with your own details. The request is for a roster, a list of the team's jobs and who handles them, with one AI agent shared by the team.